"Who actually ships the records to our dashboard, Anthropic or us?" The question comes from a developer at a job board who uses Claude to rewrite postings and is drawing the data-flow diagram for a new monitoring setup.

With OpenTelemetry tracing in the Anthropic SDK, two components share the job. The Anthropic SDK emits spans (records of individual operations, here requests and tool runner tool uses) inside the job board's own application. The application's OpenTelemetry exporter then sends those spans to the observability platform. The arrow to the dashboard therefore starts at the job board's exporter.

This split tells the developer where to make changes. The destination depends on the exporter that the application sets up: a console exporter prints spans locally, and replacing it with an OTLP exporter that points to the observability platform sends them there. The SDK calls themselves stay the same.